A museum's audio-guide chatbot answers visitors from one long set of exhibit notes. The previous maintainer left a comment saying repeated text was "already handled", and the new maintainer wants proof that the Claude API is reusing it.

Prompt caching is profiled with two checks. First, search the request-building code for `cache_control` breakpoints, the markers that set up caching. Second, look at real usage numbers: `cache_read_input_tokens` counts input read from the cache, and `cache_creation_input_tokens` counts input written to it. The code shows what was intended, and the counts show what happens in practice.

If the app logs `response.usage` per request, a representative day of logs turns the hit rate into a measurement at zero API cost. The price of a cache read differs by model, so any dollar figure needs that model's rate from the current Pricing page.